Two things in a Messages API agent loop depend on earlier messages staying the same: prompt cache matches and, on models with preserved thinking, the validity of later thinking blocks. A repeated reminder can respect both if its old copies are never edited or removed. Turn-scoped system messages allow that, since an old copy stops reaching the model while remaining in `messages`. They are marked with `clear_at: "next_user_message"` under the beta header `mid-conversation-system-clear-at-2026-08-21`.